**Admin API access by language, August 26, 2026**

The Admin API became available on August 26, 2026 in the `ant` CLI and in seven SDKs: Python, TypeScript, C#, Go, Java, PHP, and Ruby. In the SDKs it was placed under `client.beta.organization`. The coverage had gaps. Usage and cost reports remained curl-only, and so did the Claude Enterprise user-management endpoints and the Claude Enterprise analytics endpoints.